A platform engineer wants to try several hosting providers side by side. She opens the example for each one and wonders whether she has to define a separate agent and a separate place to run it for every provider.

In the self-hosted sandboxes examples for Claude Managed Agents in the anthropics/claude-quickstarts repository, she does not need a separate pair for the providers that are started by a webhook. Claude Managed Agents is Anthropic's hosted runtime for stateful, tool-using agents, in which an agent and a sandboxed environment are defined once and then run in sessions. In these examples, the agent and the environment are files, and they are created with this command:

```
ant apply
```

The five webhook-started providers share one agent-and-environment pair, which lives in `webhook-demo/`. That directory is where she finds the definitions that all five use.